**Security checklist: limiting what an agent's API key can expose**

Run these checks before attaching a vault with `environment_variable` credentials to a Claude Managed Agents (beta) session. This credential type places an opaque placeholder in the sandbox and swaps in the real secret on outbound requests. It is not yet supported with self-hosted sandboxes.

1. **Are the key's permissions minimal?** Whatever the key permits, the agent can do. Issue it with only the permissions the task needs, since each extra permission adds to the potential damage if the agent behaves unexpectedly.

2. **Which hosts may receive the secret?** Review `allowed_hosts` inside `networking`. A `"type": "limited"` list is strongly recommended.

3. **Which parts of the request may carry it?** Review `injection_location`, the optional object that sits beside `networking`. Its two booleans are `header`, for request headers, and `body`, for the request body.

4. **Were checks 2 and 3 made separately?** The two settings are independent. One picks destinations and the other picks request parts, so a tight host list says nothing about whether body substitution is on.

5. **Is `body` really needed?** Payloads are often built from content the agent is handling, which makes the body the broader exposure surface. Most services take an API key from a header, so header-only is the narrower setting. It restricts substitution to header values for that credential.

6. **Does the client trade the secret for another token?** Responses get no protection, because substitution runs outbound only. With an OAuth client-credentials grant, for example, the session token comes back into the sandbox unredacted. Make the exchange in your own code and put the resulting token in the vault.